**The `/feedback` command in Claude Code**

`/feedback` is the Claude Code command for sending feedback about Claude Code to Anthropic. Using it is the user's choice, and Anthropic may use what is sent to improve its products and services. A transcript shared through `/feedback` is kept for 5 years. The commands `/bug` and `/share` report through the same path, so transcripts shared with either of them are also retained for 5 years.